**Messages API request versus Managed Agents toolset**

The Messages API takes web domain restrictions inside the request: `allowed_domains` (hosts the tool may reach) or `blocked_domains` (hosts it may not) goes on the `web_search` or `web_fetch` tool sent with it. Claude Managed Agents, which uses the beta header `managed-agents-2026-04-01`, keeps those field names unchanged but reads them from the agent toolset. In Managed Agents, each list is capped at 64 domains.